**Getting documents into Claude: what arrived when**

A request about a document raises three questions: what format the document is in, whether the model can take that format, and whether the answer must point back to it. The Claude API's releases from late 2024 and early 2025 line up with those questions.

*The file is a PDF.* PDF support analyzes both the text and the visual content of a document, which suits an illustrated brochure. It launched on November 1, 2024, for the new Claude Sonnet 3.5 and was extended to all Claude Sonnet 3.5 models on November 13, 2024. On December 17, 2024, it became available without a beta header (the request header that opts into a beta feature), as did the Models API, the Message Batches API, the Token counting API and prompt caching.

*The material is not a PDF.* The Messages API added two more document kinds on January 23, 2025: plain text documents and custom content documents.

*The model's input types.* Capabilities differed by model and changed over time. Claude Haiku 3.5 reached the Claude API on November 4, 2024, as a text-only model, and vision support was added to it on February 24, 2025.

*The answer needs attribution.* Citations launched on January 23, 2025, the same day as the two new document kinds. The capability allowed Claude to say where a piece of information came from.

*The document might be large.* Token counting, which shipped alongside the first PDF support on November 1, 2024, determines the total tokens in a Message before anything is sent to Claude.